Whether a platform may go ahead and mark a directly contracted customer for Enterprise Frontier Safeguards (EFS) or must first ask its Anthropic account team depends on one lookup. If the customer isn't found, the platform asks the account team and serves them without EFS pending Anthropic's approval. If the customer is found, marking can proceed and no task with Anthropic falls to the customer. The lookup is the match against the EFS eligibility list.